`cache_control: { type: "ephemeral" }`, written with no other fields, creates a Claude API prompt cache entry with the default time-to-live (TTL). The TTL is how long the entry lives, and the default is 5 minutes. The TypeScript snippet below marks a system prompt block and leaves the lifetime at that default, since no `ttl` value is supplied.

```typescript
system: [
  {
    type: "text",
    text: "You are an expert on this large document...",
    cache_control: { type: "ephemeral" }, // default TTL is 5 minutes
  },
],
```